**Will the model outlast the academic year?**

A cyber range company, already verified by Anthropic, runs defensive training exercises for classes that finish in May 2027. Its exercise debriefs are generated with Claude Mythos 5, and the lead developer worries about being forced to swap models mid-course.

The lifecycle dates answer this. Claude Mythos 5 was released on June 9, 2026, its status is Active (verification required), and its retirement will come no sooner than June 9, 2027. A course ending in May 2027 falls inside that commitment. The date is the earliest possible retirement rather than a scheduled shutdown, so the model may remain available longer, but the commitment doesn't extend past that day. For cohorts that run later, the team can plan a move to Claude Mythos 5.2, the current Mythos model.